**How do I add a GitHub PAT to a vault?**

*I've made a Managed Agents vault for my user. Now I want the agent to reach the GitHub Copilot MCP server with their personal access token, in the simplest way possible.*

A static bearer credential is the simplest form for that server, and the token is the GitHub PAT itself. In the Python SDK, with `vault` as the per-user credential container you already created and `GH_TOKEN` holding the PAT:

```python
credential = client.beta.vaults.credentials.create(
    vault_id=vault.id,
    display_name="GitHub Copilot",
    auth={
        "type": "static_bearer",
        "mcp_server_url": "https://api.githubcopilot.com/mcp/",
        "token": GH_TOKEN,
    },
)
```

The `auth` dict pairs the MCP server's URL with the token the agent uses when calling it. Services that require OAuth can use a full OAuth flow with refresh instead, also supplied through `auth=`.